# Review: a draft runbook for Conditional Access errors in Claude's Microsoft 365 connector

The draft covers Microsoft Entra Conditional Access policies that block the connector for work or school accounts. Each quoted line is followed by a review comment.

> "In the sign-in logs, filter by the application M365 MCP Client for Claude and by resource."

Change this to filter by member. Blocked requests can also be recorded under M365 MCP Server for Claude, and a resource filter hides some rows.

> "For AADSTS50076 or AADSTS50158, edit the policy."

Separate the two codes. AADSTS50076 means multi-factor authentication was required on a server-side request, and disconnecting and reconnecting Microsoft 365 clears it. AADSTS50158 means an external security check was required, for example a third-party MFA provider or terms of use. The failed entry's Conditional Access tab can show which policy asked for it.

> "For location or sign-in frequency blocks, add Anthropic's main range as a trusted location."

Under **Conditional Access > Named locations**, the IP range location needs every current IPv4 range, in full, from Anthropic's Outbound IP addresses list, plus any ranges added later. **Mark as trusted location** stays unchecked so other policies using trusted locations are untouched.

> "Replace the Claude application exclusions with the new location and retest at once."

Add the location under **Conditions > Locations > Exclude** and keep the application exclusions. After saving, wait a few minutes, then have an affected member disconnect and reconnect in **Customize > Connectors**. State that the exclusion covers all members' connector activity and is not for device compliance policies.

> "If the frequency policy stays, members reconnect."

Mention that they can sign out of Microsoft in the browser, or use a private browsing window, before reconnecting.